**Q: Once my documents and question are sent with Citations enabled, how does Claude build the answer? I'm curious how it relates to hallucinations.**

Claude receives your query along with your context and the chunks, which are the pieces of your source documents, either sentences split by the API or chunks that you supplied. It analyzes the query and generates a response that includes precise citations, based on those chunks and that context, for any claims derived from the source material. On hallucinations, Anthropic says that cited text will reference the source documents in order to minimize them. Anthropic described this process in its June 23, 2025 Citations announcement, which listed the new Claude 3.5 Sonnet and Claude 3.5 Haiku as the available models.